**Decision guide: when a large change still calls for an edit prompt**

Claude, when using the QuickDesign skill from the anthropics/claude-plugins-community repository, has two ways to ask `nano-banana-2` to alter a creator's avatar photo for a UGC (user-generated content) video. An edit-style prompt ("Edit @Image1...") asks for a modification of the existing photo. A compose-style prompt ("Compose...") makes the model render a fresh image inspired by it, according to the skill. The reference file `avatar-edit-not-regenerate.md` covers two harder cases.

**Is it a significant state change?** Take a photo in which the creator has a crystal in her mouth, and a segment that needs her mouth empty. Stay with edit-style if possible:

```
Edit @Image1: change her mouth to closed and relaxed (no crystal).
```

Move to compose-style only if `nano-banana-2` refuses to honor the edit.

**Is it a complete pose change?** Going from sitting to standing is the skill's example, and it says edit-style usually still works:

```
Edit @Image1 to change her pose from sitting to standing in the same room
```

Compose-style is the fallback only when the pose change is dramatic enough that preserving the pixels is not possible anyway.

**Did the result come out as an edit?** After reading the rendered image, Claude is told to ask: "does this look like the user's selfie with a tweak, or like a fresh AI render of someone who resembles the user?" A tweaked selfie is the right outcome. A fresh render of a lookalike means, in the skill's diagnosis, that the prompt was compose-style.

The two escalation conditions differ. For a state change, the trigger is the model's refusal to carry out the edit. For a pose change, the trigger is the size of the change itself.